When a security pipeline runs several agents, they should all work from one set of documented ground rules. The April 2026 Claude Cookbook vulnerability detection agent states three: the code owner has authorized the assessment, the work happens in an isolated read-only sandbox, and the findings are headed for responsible disclosure. These claims have to stay true whenever the pipeline is used on a real target. In the Python Claude Agent SDK code, the scope is written in a string that every agent receives through `system_prompt`. The threat-model agent's `ClaudeAgentOptions` sets it this way:

```python
system_prompt={"type": "preset", "preset": "claude_code", "append": ENGAGEMENT_CONTEXT},
```

That string is named `ENGAGEMENT_CONTEXT`.